**How to set up Claude to draft a Phase 2 protocol**

Use these steps to prepare Claude for writing a clinical trial protocol from your company's files.

1. **Gather the drug files.** Attach your internal documents on the drug, the prior clinical data and all of the preclinical data. Toxicology belongs in the preclinical set. Leave personal health information out of what you attach.
2. **Add your template.** Supply the company's protocol template as a Markdown (.md) file.
3. **Add the skill.** The sample Clinical Trial Protocol skill is required for this workflow. It needs both code execution and web search. Read its README section before you use it.
4. **Add the required connector.** A connector gives Claude access to an outside service. The Clinical Trials connector, which searches ClinicalTrials.gov, is part of the required setup.
5. **Consider PubMed.** The PubMed connector is optional. With it added, Claude can search published studies.
6. **Send the request.** State three things: the drug, the condition and the primary endpoint you plan to use, meaning the main outcome that the trial will measure.

```text
Use the Clinical Trial Protocol skill to draft a Phase 2 protocol for [drug] in [condition] from the attached files. Follow our template and save the draft as a Word document.

Our planned primary endpoint is [endpoint].
```

Replace each bracketed placeholder with your own details. The template goes in as Markdown, while this prompt asks for the finished draft as a Word document. Plan for expert review of the result, which is not medical, legal or regulatory advice.